Step 1 of the civil workflow in the `/claim-chart` skill, part of Anthropic's claude-for-legal repository, is "Identify the claim(s)." Claude is told to settle four points: the cause of action or defense, the side, the jurisdiction (state and court), and the pleading. Multiple counts are charted separately. The complaint, counterclaim or answer is loaded so that the chart tracks the counts actually pleaded and not a generic version of them.